**`authorization_token` for servers behind an MCP tunnel**

`authorization_token` is an option in the `mcp_servers` entries of the MCP connector, the beta Messages API feature for calling remote Model Context Protocol (MCP) servers. It authenticates the request to the upstream server. It matters for MCP tunnels on Claude Platform (research preview) because a tunnel carries encrypted traffic to your server but does not authenticate to it. The same limit applies in Claude Managed Agents. A server that requires OAuth or a bearer token gets it independently of the tunnel, as any other MCP server would.